Acting as a Google Workspace user instead of as the service account takes two steps with a `gcp_service_account_key` credential in a Claude Tag Bundle. A Google Workspace administrator grants the service account domain-wide delegation, and the credential names the user by email address. Without that address, Claude acts as the service account itself. In the beta Claude Tag API, which only Claude Enterprise organizations can use, the address goes in the optional `auth` field `subject`.